**After updating Claude Code, my personal instructions in `~/.claude/CLAUDE.md` stopped applying. I use `CLAUDE_CONFIG_DIR`, if that matters.**

It does matter. With `CLAUDE_CONFIG_DIR` set, instruction files in `~/.claude` can stop loading in Claude Code v2.1.347 or later. You can keep the existing file in use by importing it from the config directory. Add this line to `$CLAUDE_CONFIG_DIR/CLAUDE.md`:

```markdown
@~/.claude/CLAUDE.md
```

The `@` line is an import that pulls in your original `CLAUDE.md`. In your next session, run `/context all` and check the **Memory files** list to see which instruction files loaded at launch.